Access Transparency events keep being recorded while Anthropic's Compliance API is off, provided that the organization is enrolled in Access Transparency. The organization can't read them during that time. After the Compliance API is turned back on, the Activity Feed, which serves the organization's activity events, returns them. This differs from ordinary Activity Feed activity, which isn't recorded at all while the API is off.